Jamf's self-evaluation skill in Claude Cowork guides an engineer through a performance review one competency at a time. For each, it asks about a specific behavior, listens to the answer, and then pushes for a concrete example. Jamf software engineer Nick Benyo illustrated this with the claim "I do thorough code reviews": the skill follows up by asking what review, what feedback the engineer gave, and what changed because of it. When an engineer gets stuck, the skill can pull up their recently closed Jira tickets to jog their memory.